**Workflow review: a monthly forecast routine in Claude for Excel**

A finance manager on a Team plan asked a colleague to review how she uses Claude for Excel, the add-in that brings Claude into Excel (also available on Pro, Max, and Enterprise plans). The colleague left four comments.

**Comment 1: retyped preferences.** "Every chat opens with 'always bold column headers' and your currency preference. Move both into the Instructions field, under Settings in the add-in sidebar. They will then apply to all your Excel conversations, and you can add recurring context about this forecast too. They stop at Excel, though. PowerPoint and Word keep their own Instructions."

**Comment 2: manual sensitivity runs.** "You edit the growth assumption by hand and note each result. Try 'Flex the growth rate from 5% to 10% and show me the impact on terminal value.' The add-in changes cell values while leaving formula relationships intact, so the cells downstream recompute correctly."

**Comment 3: pasted material and repeated steps.** "Two features cover this. Connectors bring external context into the workbook, and Skills apply reusable task recipes. The outside information you paste in points toward a connector, and the checklist you spell out each month points toward a Skill."

**Comment 4: restarting chats early.** "You abandon conversations for fear they will get too long. Claude for Excel has auto-compaction, which means longer conversations are automatically compacted into new ones to avoid running out of context."

The colleague kept one part of the routine unchanged: the manager reviews every change before finalizing the forecast.